A translation agency's small service inspects uploaded documents and silently ignores every other message. After a brief outage the service is healthy again, yet screening of Claude uploads has not resumed.

With Inference hooks on Claude Enterprise, an AI security server must give a verdict for prompts even when its job is limited to file checks (beta). Once the circuit breaker trips, its recovery checks send only a prompt. A server that leaves that prompt unanswered keeps the breaker tripped until someone turns **Enforce verdicts** back on. **Test connection** has the same dependency, since it sends only a test prompt.

The developer makes the service return a valid verdict for prompt frames with HTTP 200, runs **Test connection** to see the answer arrive, and then turns **Enforce verdicts** on again.